An engineer building a lecture-transcription tool for a tutoring company starts his bot and watches it wait for Zoom's notice that streaming has begun. The notice never comes, and the wait runs out.

The partner-built Zoom plugin's RTMS Bot guide, in Anthropic's knowledge-work-plugins repository, calls this "Webhook Never Arrives". RTMS (Real-Time Media Streams) bots depend on the `meeting.rtms_started` webhook, through which Zoom sends the signaling and media WebSocket URLs; there is no polling fallback. The symptom is a timeout in this call:

```javascript
const rtmsInfo = await waitForRTMSWebhook(MEETING_UUID);
```

The guide lists two checks first. He should confirm that his webhook endpoint is HTTPS and publicly accessible. He should then open Event Subscriptions in Zoom Marketplace and confirm that `meeting.rtms_started` is enabled.